**Q: Big demo video for a claude-code-playground entry. Commit it or link it?**

Link it. The "Demo" section of the entry README template in Anthropic's claude-code-playground repository accepts a screenshot, a GIF or a short video, or a link to one of those. It also gives a size guideline: "Keep binary assets small; link out for anything large." A small screenshot or a brief GIF fits that guideline as a file included with the entry, while a large video belongs elsewhere, with the README's Demo section pointing to it. The template sits at `_template/README.md` in the repository.